Players of a text adventure often wander off mid-quest. When one comes back after lunch and types a command, the game crashes with a 404 error and the story is gone, because the app relied on the Claude API to hold it.

The game uses message threads, a beta feature in which the API keeps the conversation and later requests send only new messages. Threads are best-effort and short-lived: an application should plan for expiry 5 minutes after the last response that the API stored.

Recovery takes three steps:

1. Keep the application's own copy of the conversation.
2. When a later request returns a 404 error, check whether `error.details.error_code` is `thread_not_found`.
3. If it is, send the full conversation again and start a new thread.

With the saved copy resent, the player's quest resumes from the last scene.